Teachers using Farida's timetable builder report that it sometimes comes back in its starting state. Her script assumed that, once loaded, it would keep running for the whole conversation. The builder is too wide for the chat, so only a card represents it there.

The symptom follows from what her MCP App declares. Its view, one rendered instance of the app's UI in Claude, lists `fullscreen` without `inline` in `availableDisplayModes`, so Claude shows a card in the conversation in place of the view. Behind that card, the view can stop running, for example when the user hasn't seen it yet or after the view requests `inline`. When it loads again, it starts from the app's HTML. Farida should write the script on the assumption that it may start fresh from her HTML whenever the view reloads.